A retention window expires, a user deletes a chat in claude.ai, or an integration issues a hard delete: after any of these three events, the affected content is gone for retrieval purposes. A team that wants to keep such content has to export it to its own archive before the event takes place. Retention-removed content, the content of user-deleted chats, and hard-deleted content all sit outside what Anthropic's Compliance API includes.